Leftovers from a failed setup Job can still appear in the namespace at the end of removing a Claude Enterprise MCP tunnel from a cluster. One command clears the Job and its objects by matching the name `mcp-tunnel-setup`, for an install named `mcp-tunnel`:

```bash
kubectl delete job,sa,role,rolebinding,netpol -n mcp-tunnel \
  --field-selector metadata.name=mcp-tunnel-setup
```

An object that persists on an Argo CD install needs a finalizer taken off, which `kubectl edit` can do. The finalizer to remove is `argocd.argoproj.io/hook-finalizer`.